**My script assumes the pod always has the same name as the `sandbox` object in self-hosted Claude Managed Agents. Safe assumption?**

It isn't, because the two names can differ. Where they do, the `sandbox` object's `agents.x-k8s.io/pod-name` annotation gives the pod's name. The lookup is identical on GKE and on other Kubernetes. With `SANDBOX` already set to the sandbox's name:

```bash
POD=$(kubectl -n cma get sandbox "${SANDBOX:?}" \
  -o jsonpath='{.metadata.annotations.agents\.x-k8s\.io/pod-name}')
kubectl -n cma delete pod "${POD:-${SANDBOX:?}}" --grace-period=1
```

Keep the backslashes before the dots in the annotation key. The expression `${POD:-${SANDBOX:?}}` covers both cases: it uses `POD` when the lookup returned a name and falls back to the sandbox's name when `POD` is empty. Pause the session's agent before the delete.